To change something like the log level of a self-hosted Claude Managed Agents server, first identify how the server is deployed. With Docker Compose, open the directory of the extracted archive that contains `docker-compose.yml`; the file to edit sits beside it and is named `compose.config.yaml`. With Kubernetes, the edit belongs in your Helm values file, where the settings are supplied to the server chart as the `server.config` value.